**Why a worker-classification analysis may not carry over**

If a worker ends up performing the job somewhere the analysis did not cover, or if the classification later has to serve an additional legal purpose, the earlier analysis may not apply as written. States and countries differ materially in their classification rules, and even purposes diverge: federal payroll tax is often governed by a different test than state wage/hour. Anthropic's claude-for-legal repository builds this caveat into its worker-classification skill under the label "Jurisdiction assumption."